**Who actually runs the MCP Filesystems Working Group? I'd like to know whose names to look for on GitHub.**

The Filesystems Working Group of the Model Context Protocol (MCP) has three leads. Sambhav Kothari of Bloomberg is `@sambhav` on GitHub, Ola Hungerford of Nordstrom is `@olaservo`, and Daniel Temesgen of Bloomberg is `@DanielTemesgen`. The group's charter lists each of them as serving an initial term. Together they lead the effort to align MCP Resources with general filesystem semantics, so that clients have one interface for discovering, retrieving and modifying filesystem-shaped resources.